**`StorefrontBackend` and `ShoppingAgentConfig`: a deployment's two tasks**

`StorefrontBackend` and `ShoppingAgentConfig` are the two pieces that a business supplies when it deploys the shopping agent from Anthropic's anthropics/commerce-agents repository. The deployment implements `StorefrontBackend`, which is defined in `backend.py`, and constructs a `ShoppingAgentConfig`, which is defined in `config.py`. The rest of the `shopping_agent` package is consumed as is. For catalogs whose products have options and variants, `docs/backends.md` covers how to map them onto `Product`.